**Q: I'm writing an MCP server with webhook events. Can I be generous and grant clients a longer lifetime than they asked for?**

Generally not. Under SEP-3415, the MCP Events Extension proposal created 2026-10-05, the expiry you grant in `refreshBefore` SHOULD be less than or equal to the lifetime the client suggested with `ttlMs` in `events/subscribe`. The client asked for what it can commit to refreshing, and a longer grant risks your server POSTing events to an endpoint after the client's expected lifetime has passed.

One exception is sanctioned: a server-side floor. If a client suggests an impractically short lifetime, your server MAY clamp it up to its minimum TTL (time to live) to protect itself from refresh storms. The client sees the clamp in the returned `refreshBefore` and schedules from it.